A supplier has sent a forty-page agreement to a commercial lawyer at a grocery chain, and the buying team wants comments soon. He needs to know which clauses depart from the company's usual positions and what wording to propose instead.

In the Legal plugin for Claude, the command for this is:

```
/review-contract
```

It reviews a contract clause by clause against the organization's configured negotiation playbook, meaning the standard positions, acceptable ranges and escalation triggers that the team has defined. The review comes with GREEN/YELLOW/RED flags and specific redline suggestions, which are proposed edits to the contract text. The plugin's review-contract skill flags deviations, generates redlines and provides business impact analysis, and it is meant for cases such as vendor or customer agreements.

The lawyer still reads the result himself, since the plugin's listing says that all outputs should be reviewed by licensed attorneys.